# Troubleshooting: "Client application is not authorized for this resource"

**Applies to:** the Anthropic-hosted remote Microsoft 365 connector for Claude Desktop on 3P.

**Symptom:** Sign-in succeeds, but the connector returns *Client application is not authorized for this resource*.

**Cause:** Anthropic keeps an allowlist of the tenant and client IDs that may call the connector service. Until your IDs are added, sign-in works and the connector returns this message.

**Resolution:** Email your Anthropic representative, or open a support ticket, with two values:

- your Directory (tenant) ID
- the Application (client) ID of the desktop client app that you registered in your Microsoft Entra tenant for Claude Desktop

Allowlisting is typically completed within two to three business days.

**Settings to review while you wait**

*The desktop client app's permission.* The app needs the delegated `access_as_user` permission on Anthropic's connector app. To add it, open **API permissions → Add a permission → APIs my organization uses**, search for `Anthropic` or paste the connector app ID, choose **Delegated permissions → access_as_user**, and select **Add permissions**. Then select **Grant admin consent** for your organization.

*The template values.* The **Microsoft 365** entry under **Remote templates** takes three fields. The first two should be the same IDs that you sent to Anthropic.

| Field | Expected value |
| - | - |
| Client ID | The desktop client app's Application (client) ID |
| Tenant ID | Your Directory (tenant) ID |
| Scope | `api://07c030f6-5743-41b7-ba00-0a6e85f37c17/access_as_user offline_access` |

In the scope string, `07c030f6-5743-41b7-ba00-0a6e85f37c17` is the connector app ID. A FedRAMP or GovCloud deployment puts a different app ID there, which the Anthropic representative provides.